**`new WorkPoller()`, `environments.NewWorkPoller()`, `work.poller()`**

`new WorkPoller()` in TypeScript, `environments.NewWorkPoller()` in Go, and `work.poller()` in Python create the SDK poller for self-hosted Claude Managed Agents (beta). The poller watches the environment's work queue and hands your program each session it claims. It does not start a sandbox; launching one is left to your code. Use it in place of `ant beta:worker poll --on-work` when the claiming should happen in your own program.